**Q: Could someone show me the Python call for creating a coding agent with Claude Managed Agents?**

Call `client.beta.agents.create`, where `client` is your already configured Python SDK client. Claude Managed Agents is in beta, and the method sits under `beta`:

```python
agent = client.beta.agents.create(
    name="Coding Assistant",
    model="claude-opus-5-6",
    system="You are a helpful coding agent.",
    tools=[
        {"type": "agent_toolset_20260401"},
    ],
)
```

The `name` and `model` arguments are the required ones. The `system` argument sets the agent's persona, and the `tools` entry turns on the pre-built agent toolset, which covers writing code, reading files, searching the web and more. The response includes the new agent's `id`, which you reference each time you start a session.